Thumbs up/down reports from users are the metric that matters most when a new model is assessed for Notability Learn, according to Matt Todd, Senior Engineer at Notability. Because model output can fail in many different ways, the team also leans heavily on qualitative evaluation. An internal evaluator checks every release, and new Claude models reach users gradually as the team monitors perceived performance. This is how Notability vets the models behind the study layer of its note-taking app.